Define the schema, handle the callback, return a result: a developer who has wired up a typed interface has done this before. The same steps connect a function such as a currency converter to the Claude API. What the converter accepts and returns is fixed by the developer in advance. Whether a given user message warrants a conversion, and with which arguments, is left to Claude, which judges from the conversation. That split of roles is the tool-use contract.